`option.WithJSONSet` is a request option in the Anthropic Go SDK that adds an undocumented field to the JSON request body. Its first argument is a path written in sjson syntax, and its second is the value to place at that path.

```go
// params is an anthropic.MessageNewParams value
client.Messages.New(context.TODO(), params,
	option.WithJSONSet("some.json.path", map[string]string{"my": "object"}),
)
```

Here the map is written into the body at `some.json.path`.